Spotting an App Store label or a consent management platform (CMP) configuration that predates the latest privacy policy update requires knowing where each one lives and when it last changed. Those two details are therefore stored as practice-profile fields for every commitment surface. A sweep can then compare each surface with the current policy and raise a flag where they diverge, for instance a label that may not reflect a new data category. The instruction to add these fields comes from policy-monitor, a skill in the privacy-legal plugin of anthropics/claude-for-legal.